**Where to import the types for a computer tool's name and input**

The toolset class and the types for an `execute` override come from different modules in the Claude TypeScript SDK. The beta class `BetaAbstractComputerToolset20260801` is exported by `@anthropic-ai/sdk/helpers/beta/toolsets`, whereas the types for the override's `name` and `input` parameters live in `@anthropic-ai/sdk/resources/beta`. Annotate `name` with `BetaComputerMemberName` and `input` with `BetaComputerMemberInput`.

```typescript
import { BetaAbstractComputerToolset20260801 } from "@anthropic-ai/sdk/helpers/beta/toolsets";
import type {
  BetaComputerMemberName,
  BetaComputerMemberInput
} from "@anthropic-ai/sdk/resources/beta";
```